`small-business/shared/personal-data.md`, the shared personal-data file in Anthropic's small-business plugin, places three kinds of identifying numbers among the fields never reproduced in any output: Social Security numbers, individual tax IDs and national ID numbers. It allows a single exception, which it calls "the one designed exception": a business EIN (employer identification number) on a 1099 tax form.